**Foundry requests with no Azure credential**

Claude Code can send Microsoft Foundry requests without an Azure credential while keeping any `Authorization` header that you provide, such as one set in `ANTHROPIC_CUSTOM_HEADERS`. That behavior suits an LLM gateway, the proxy your organization runs between Claude Code and the provider, that injects its own `Authorization` header. Two conditions enable it. Neither `ANTHROPIC_FOUNDRY_API_KEY` nor `ANTHROPIC_FOUNDRY_AUTH_TOKEN` should have a value, and `CLAUDE_CODE_SKIP_FOUNDRY_AUTH` should be `1`.

```powershell
$env:CLAUDE_CODE_SKIP_FOUNDRY_AUTH = "1"
```